**A subagent report that opens with a warning**

A mobile developer has Claude Code delegate a dependency cleanup to a subagent, and the returned report begins with a security warning. She assumes the work was lost. It wasn't. In auto mode, a classifier model reviews the work and final report of a finished subagent, other than an agent team teammate, before the parent session reads the report, and a problem in that review changes how the report is labeled.

- If the classifier flags the subagent's work or report, or a separate API safety check refuses the review, the report is still delivered with a security warning prepended.
- If the classifier is unavailable for the review, the report arrives with a note to verify the subagent's work before acting on it.

In either case she can read the report and inspect the subagent's changes before building on them.